`stringValue` is the result-cell key under which the Amazon Redshift Data API returns timestamps and `super` data, among other types. According to the redshift-api skill in Anthropic's claude-tag-plugins repository, timestamps take the form below, with no `T` between date and time. A `timestamp` value carries no zone, while a `timestamptz` value carries an offset. The semi-structured `super` type is delivered as a JSON string.

```
YYYY-MM-DD HH:MM:SS[.ffffff]
```